**Q: My MCP server's OAuth discovery fails in Claude Code. Can I point it at the metadata myself? I'd also like to know when a connector breaks.**

Claude Code 2.1.69 covered both. It added the `oauth.authServerMetadataUrl` config option for MCP servers, which specifies a custom OAuth metadata discovery URL for cases where standard discovery fails.

The same release changed how failures of claude.ai MCP connectors are reported. Previously, a failed connector silently disappeared from the tool list. Version 2.1.69 changed that so Claude Code shows a notification when a claude.ai MCP connector fails.